**Q: I'm stuck on a Zoom Meeting SDK bug and want to escalate. I should gather logs and repro steps before contacting anyone, correct?**

Correct, and you should also record your version and platform. The Meeting SDK troubleshooting guide in the partner-built Zoom plugin for Claude lays out four steps for getting support:

1. Collect the SDK logs.
2. Note the SDK version and platform.
3. Document the steps to reproduce the problem.
4. Contact Zoom Developer Support at https://devsupport.zoom.us/.

The guide also lists the Zoom developer forum, at https://devforum.zoom.us/, as a resource. Contacting Developer Support comes last in the sequence, after the logs, version details and reproduction steps are in hand.